**`tool_use_id` in browser use results**

`tool_use_id` links a `tool_result` to the `tool_use` block it answers. With the Claude API's browser use tool (`browser_toolset_20260801`), your application sends one result per call, all in a new `user` message, and each result also echoes the `toolset_name` of its call.

```json
{
  "type": "tool_result",
  "tool_use_id": "toolu_01D7FLrfh4GYq7yT1ULFeyMV",
  "toolset_name": "browser",
  "content": [{ "type": "text", "text": "Clicked element ref_3." }]
}
```

Leaving any call without a result causes the API to reject the next request.